Tidy by habit, the engineer behind a construction-estimating agent wrote a helper that strips old "tell the user what you're doing" nudges out of the conversation before each new request.

The helper should go. Those nudges are turn-scoped system messages on the Claude API: entries with `"role": "system"` and `"clear_at": "next_user_message"`, sent with the beta `mid-conversation-system-clear-at-2026-08-21`. Their instruction already lasts only until the next user message, so deleting them isn't needed to end their effect.

Each reminder belongs in the `messages` array for the rest of the conversation, for two reasons. The prompt cache keeps matching when the earlier history is unchanged, and the thinking blocks that Claude produced after a reminder stay valid. The agent loop therefore only appends: the assistant content, then the tool results, then a reminder when one is due.